"Fix gaps in the limit" sets out what happens when the product-enforced restriction of a non-promptable Claude Platform offering turns out to have a gap. The gap needs to be fixed. If that can't be done promptly, the builder should treat the offering as promptable. Anthropic's page "Requirements for promptable and non-promptable offerings" lists what a promptable offering requires.